**Moving an `.mcp.json` server entry into a subagent file**

If you already know how to describe an MCP server in `.mcp.json`, you know the format for defining one inside a Claude Code subagent, because the two share a schema. Use the server's name as the key and nest its settings beneath it. The type can be `stdio`, `http`, `sse`, or `ws`. The result is an inline definition, and it belongs in the list under the subagent's `mcpServers` frontmatter field.